To build a morning report, a bike-share operator's assistant checks dock status, battery levels and repair tickets for dozens of stations. All those tool calls make the report slow and heavy on tokens.

Programmatic tool calling on the Claude API is designed for this pattern. It lets Claude call tools from within code execution, the sandbox where Claude runs code. The purpose is to reduce latency and token usage in multi-tool workflows, which are the two symptoms that the operator sees.

Anthropic launched programmatic tool calling in beta on November 24, 2025. As of February 17, 2026 it was available with no beta header required, and the code execution tool also stopped needing a beta header that day. The developer can use the two together without a beta header for either.